**What goes in the meta block of a math check built by the k12-check-for-understanding skill, and does the order matter?**

The order is fixed. The math reference file, `references/math.md`, belongs to the k12-check-for-understanding skill in Anthropic's k12-teacher-skills GitHub repository, a skill that builds a 1–3 item formative check for a math standard. It tells Claude to give the meta block, the labeled rows that describe the check, six rows in this sequence:

1. `Standard`
2. `Grade`
3. `Rigor`
4. `Learning goal`
5. `Prerequisite standards`
6. `Leads to`

That file specifies the content of each row. The templates for laying out the meta block are kept separately, in `references/output.md`.